A sprint retrospective tool at a veterinary clinic software company was supposed to cover two weeks of Claude Code activity. Its author set `starting_at` to the first day of the sprint and received numbers for that one day alone.

That is how the Claude Code Analytics API works. On `/v1/organizations/usage_report/claude_code`, `starting_at` is a required string holding one UTC date in YYYY-MM-DD format, and it returns metrics for that single day. It does not begin a range. The other two parameters are optional: `limit`, an integer page size, and `page`, a string cursor taken from the previous response's `next_page`.

Covering the sprint takes one request, plus any follow-up pages, for each date:

```bash
curl "https://api.anthropic.com/v1/organizations/usage_report/claude_code?\
starting_at=2025-09-08" \
  -H "anthropic-version: 2026-10-21" \
  -H "x-api-key: $ANTHROPIC_ADMIN_KEY"
```

The key is a Console Admin API key; an `org:admin` access token or an organization-scoped personal or service account key also works.